**`status: disabled` in the Claude Desktop configuration**

`disabled` is the `status` value in the Admin API's `desktop_config` document that stops serving the configuration to users' apps, as though none had been saved. An app that is already running isn't interrupted. At its next launch it displays a **Restart required** prompt, and the **Restart** button there returns the device to standard Claude Desktop, signed out. New sign-ins remain in standard Claude Desktop too.